# Troubleshooting: a TypeScript MCP server does not show up in Claude for Desktop

**Symptom:** A Node-based MCP server was added to `claude_desktop_config.json`, the file in which Claude for Desktop lists its servers, yet no MCP elements are visible in the app.

**Background:** Claude for Desktop hides its MCP interface elements until one or more servers are properly configured. Work through the checks below.

- **Is the entry in the right place?** Servers belong inside the `mcpServers` key.
- **Was the app restarted?** Saving the file has to be followed by a restart of Claude for Desktop. Check also that the app is on its latest version.
- **Was the server built?** For a TypeScript server such as the weather example, the host runs `build/index.js` through `node`. That file comes from `npm run build`, and the server will not connect without it.
- **Is the path in `args` absolute?** A value like `build/index.js` is not enough. Print the project folder with `pwd` on macOS or Linux, or with `cd` in Windows Command Prompt, and write out the whole path.
- **On Windows, are the separators written for JSON?** Use either doubled backslashes (`\\`) or forward slashes (`/`).
- **Does `command` need more than `node`?** The bare name may not suffice, in which case the field takes the full path to the executable. These commands report it:

```bash
# macOS/Linux
which node
```

```powershell
# Windows
where.exe node
```

After any correction to the file, save it and restart Claude for Desktop again.